After turning down how hard Claude works in a campground-booking agent, a developer expected only the hidden reasoning to shrink. The logs show other shifts too: the written replies changed in length, and so did the agent's use of its availability lookup.

This is consistent with what the effort setting on the Claude API controls. Effort sets how many tokens the model spends overall, and that covers three things: thinking, text and tool calls. It is more than a dial on thinking.

How the spending divides among the three differs by model, so a result seen on one Claude model shouldn't be assumed for another. The developer sweeps the effort levels on the eval for the model actually in use, since a lower level gives up some capability in exchange for fewer tokens.